**Since it's my API call, I expect the C2PA credential on Claude's code execution images to name my company as the maker. Correct?**

It names Anthropic as the issuer, and your company doesn't appear. On the Claude API, the Content Credential on supported sandbox media downloaded through the Files API is a cryptographically signed manifest embedded in the file's metadata. Besides the issuer, it carries a timestamp and this action description:

"Claude provided this file at the request of a user and may have created or modified the file contents."

The manifest records nothing about you, your organization, or your request. Its wording is also limited: it says that Claude provided the file and may have created or modified it, which stops short of stating that Claude made all of the contents.